**Q: I came across Chargebee in the Claude marketplace. What is it, and what data does it give Claude?**

Chargebee is a plugin listed in the Claude marketplace under the tagline "Live billing intelligence for your revenue team". It connects Claude to your live Chargebee data in four areas: subscriptions, invoices, customers and payments. As the tagline indicates, the listing is aimed at revenue teams. Once the connection is in place, the listing says, you can put billing questions to Claude in natural language and get answers immediately. The listing page has an "Add to Claude" button.